**Q: I want to call my Claude survey something like "Q3 finance check-in v2." Will employees see that? And do I have to remember to shut it off?**

Employees won't see it. The name you give a survey is for internal use only and is never displayed to the people answering, so a working label like that is fine. There's also nothing to switch off by hand: you choose a start date and an end date, the survey runs during that window, and it closes on its own. If you want to stop sooner, open the survey's results page and close it early. Surveys are a beta feature for Claude Enterprise plans, unavailable during the beta to organizations with customer-managed encryption keys (CMEK).